The word "succeeded" in `deployment_run.succeeded` refers to one step: a scheduled run of a Claude Managed Agents deployment created its session. This webhook does not report how the agent's work inside that session turns out. After receiving it, fetch the deployment run identified by `data.deployment_run_id`, read its `session_id`, and subscribe to that session's events to follow the work. Manual runs never emit this webhook.